After his game studio moved Claude Code behind a company proxy, Tomasz compared captured traffic from before and after the move. One streaming option for tool calls that appeared on his direct connection never reached the proxy, and he spent an afternoon hunting for a filter rule that removed it.

No rule was removing anything. The option is fine-grained tool streaming, and Claude Code keeps it as a direct-connection default. Whenever requests route through a custom base URL, such as an LLM gateway set with `ANTHROPIC_BASE_URL`, the feature is off by default and Claude Code doesn't send it.

The gateway receives it when developers opt in on the Claude Code side with an environment variable:

```bash
export CLAUDE_CODE_ENABLE_FINE_GRAINED_TOOL_STREAMING=1
```

Changing the proxy's forwarding rules can't turn the feature on, so Tomasz sets the variable in the environment where Claude Code runs.